People who did visual work in Anthropic's standalone design tool were told in September 2026 that it would go on working as it had. The assurance accompanied a new way to reach the same tool, from within an ordinary Claude conversation, which arrived when Cowork and chat merged into one Claude. The tool is Claude Design, and it can be used either separately or inside a conversation.